A developer at a government lab wants to paste a permanent key into a script that calls the model overnight. Her reasoning is that the lab passed its yearly government audit, so Anthropic's security rules were waived.

Most were not. For Specialized Access in the Cyber Verification Program, a FISMA Authority to Operate with an annual independent Inspector General assessment against NIST SP 800-53, or an equivalent national scheme, satisfies only Managed Devices and Malware Protection, Background Checks, and Incident Procedure.

Everything else still applies, including Multi-Factor Authentication, Credential Management, Single Sign-On and Organization Accounts, Approved Users, Gateways, Customer-Operated Credential Systems, Revocation, Offboarding, and Network Egress.

Her plan fails Credential Management: on Anthropic's first-party API and Console, static or long-lived API keys are not permitted. The script must authenticate with short-lived credentials issued and managed by the platform's native identity service.